Getting Amazon Bedrock settings from one evaluation device out to a fleet running Claude Desktop on 3P (third-party inference) takes a file that MDM (mobile device management) tooling can deploy. Windows devices take a `.reg` file, and macOS devices take a `.mobileconfig` file. The app generates either one from the values in its in-app configuration window, as the last configuration step, when the administrator clicks **Export**.